**Is Vertex AI gone? I can't tell which Google Cloud option I should use for Claude Code.**

Vertex AI was renamed. It is now called Google Cloud's Agent Platform, and Google manages it. Claude Code can reach Claude models through it using your Google Cloud project.

Agent Platform is one of two ways to use Claude through a Google Cloud project. The other is Claude Models on Google Cloud (Anthropic managed), which has its own, separate setup steps for Claude Code. Find out which offering your project uses before configuring anything, because the Agent Platform instructions, including the login wizard and the manual environment-variable setup, are not the steps to follow for the Anthropic managed offering.